When a service issues a fresh password or token, the Claude Tag Bundle credential that uses it can be refreshed without deleting it. In the beta Claude Tag API for Claude Enterprise organizations, send `POST /credentials/{credential_id}` under the Bundle's URL with the new secret in `auth`; it takes the old one's place. For a `basic` credential, the body looks like this:

```json
{
  "auth": {
    "type": "basic",
    "username": "NEW_USERNAME",
    "password": "NEW_PASSWORD"
  }
}
```

The other types use different fields: `private_key` for `oauth2_jwt_bearer`, `key` for `gcp_service_account_key`, and the full `headers` list, values included, for `bearer`.